**Why a migrated scheduled task can show up turned off**

A Claude Desktop user may find that a scheduled task they had left on is off after the device moves to an Enterprise Admin Console organization. This can happen when the user had already created a scheduled task in that organization: earlier tasks from the same tab (the Claude tab or the Code tab) can then come over disabled. Otherwise a task keeps its previous on or off state. Each migrated task is also set to **Default model**. The mechanism behind this is automatic import, which copies users' earlier work on the device into the organization.